Setting `strict` on a tool in a Claude API request makes tool names and inputs follow your tool definitions, a feature known as strict tool use. Four tools don't support it: the MCP connector's `mcp_toolset`, the computer use toolset `computer_toolset_20260801`, the browser use toolset `browser_toolset_20260801`, and the wait tool. Every other tool does. One combination is also excluded: a user-defined tool with `strict: true` can't name a code execution caller in `allowed_callers`.